Who should do what when a team of agents repairs the queue logic of an electric-vehicle charging app? The developer's first attempt let every helper edit the code, then pasted all their comments into one long report full of repeats and unconfirmed complaints.

A multiagent session in Claude Managed Agents (beta) supports a clearer division. An engineering lead on `claude-opus-5-6` makes the code change itself. It sends the same review brief to several read-only reviewer threads, which are isolated conversations running a reviewer agent on `claude-sonnet-5-6` with only `read`, `glob` and `grep` enabled. A test writer, also on `claude-sonnet-5-6`, gets a self-contained brief: the module path, the behavior to pin down and the test command. When reports come back, the lead removes duplicate findings and checks each remaining one against the code. The fix and the summary stay with the lead.